**Tracing when Claude Code Security scans start, stop or get switched off**

Four activity types in the Compliance API feed (`GET /v1/compliance/activities`) follow the scanning itself in Claude Code Security. When a scan is started, look for `claude_code_security_scan_created`. If a project's in-flight scans were cancelled, the record is `claude_code_security_scan_cancelled`. Archiving one run, unarchiving it, or resuming it after a billing pause yields `claude_code_security_scan_run_updated`. Turning Security Center scanning on or off for an organization shows up as `claude_code_security_center_config_updated`. Any of these can be passed in the `activity_types[]` query parameter, which cannot be combined with `exclude_activity_types[]`.